"Examples of actions that warrant confirmation" is the heading of a list inside Anthropic's sample autonomy-and-safety prompt, which makes Claude Opus 4.6 ask the user before potentially risky steps. The list has three groups:

```text
Examples of actions that warrant confirmation:
- Destructive operations: deleting files or branches, dropping database tables, rm -rf
- Hard to reverse operations: git push --force, git reset --hard, amending published commits
- Operations visible to others: pushing code, commenting on PRs/issues, sending
messages, modifying shared infrastructure
```